`reference/variant-generation.md` is the file that the `design-space-explore` skill, part of the Claude for Manufacturing plugin, uses for Steps 3 to 7. It covers three pieces of work: confirming the variant plan, generating the variants and producing the manifest. The variant plan is the set of parameters, ranges and resulting count agreed before a batch runs in Autodesk Fusion, and the manifest is the record with one row per variant.